An infrastructure administrator at a university lab wrote a managed settings file that points Claude Code at a custom API address and names a helper for the key. After the organization's Owner saved a policy in the claude.ai console, the file's other environment variables kept working but the address didn't.

Claude Code v2.1.223 or later merges the managed `env` block per key, with an exception called credential-paired routing. Some credential keys, such as `apiKeyHelper` and `otelHeadersHelper`, are read from the selected managed source only. A source that pairs routing variables with such a key contributes those routing variables only when it is the selected source.

Server-managed settings (Team and Enterprise plans) rank above the file, so the file lost the slot and its routing variables dropped out. The administrator should keep the helper and its routing variables together in the selected source, which `/status` shows.